If Claude Code refuses a plugin because its id maps to the same disk folder as a plugin you already have, you can't keep both. To get the new one, uninstall the existing plugin first and then repeat the install. The refusal tells you how by naming the `claude plugin uninstall` command or the `/plugin` uninstall step for the installed plugin, alongside the sentence `Only one of the two can be installed.`